**A museum's background notes cost more than expected**

Curators at a natural history museum ask a Claude API assistant to gather sources and draft background notes for new exhibits. The developer turned the thinking depth all the way up to be safe, and the monthly bill shows it.

The setting to revisit is effort (`output_config.effort`), which scales thinking and tool-call depth without changing the model, on models that expose it. For research and knowledge work, Anthropic's published runs found a nearly flat curve. `high` bought nothing measurable over `medium`, and `medium` matched its accuracy for noticeably less. `low` lost a few points and took a third to a half off cost per task. Lower effort also answers faster.

Those results are directional and vary by model. The developer should run the museum's sample requests at each level the model accepts, changing only `output_config.effort`, and compare accuracy with cost per task.